claude-tag-troubleshoot is a Claude Code plugin published in Anthropic's GitHub repository anthropics/claude-tag-plugins. Its job is to help users set up @Claude and debug it. @Claude is the agent that responds when someone tags `@Claude` in a connected chat surface. The repository's plugin table summarizes claude-tag-troubleshoot as a way to configure and debug @Claude agents, covering agent scopes, profiles, connections and plugin or skill loading.